The second-agent review pattern for dynamic workflows in Claude Managed Agents (beta) has another agent recheck each item of a run, such as every contract in a large batch. Its scope is the items of a run only. An agent that answers one question at a time, like a document Q&A agent, a tutoring solver or a support agent, should still work out each answer itself without extra checkers, unless the user explicitly asks for a checker.